The link label shows up neatly in Yuki's custom Claude Code bar, but clicking it does nothing. She is a QA engineer, and she has already confirmed that her terminal supports OSC 8 hyperlinks, the escape sequence that makes terminal text clickable.

When link text appears in the Claude Code status line but isn't clickable, Claude Code may not have detected hyperlink support in the terminal. The `FORCE_HYPERLINK` environment variable overrides that detection. It has to be set before launching Claude Code:

```bash
FORCE_HYPERLINK=1 claude
```

In PowerShell, Yuki sets the variable in the current session first:

```powershell
$env:FORCE_HYPERLINK = "1"; claude
```

If the link still doesn't respond, other causes remain possible. Terminal.app does not support clickable links, and SSH and tmux sessions may strip OSC sequences depending on configuration.